**Q: Someone filled our Claude Tag Bundle in claude.ai and one repository list has 1,200 entries. I thought 1,000 was a hard cap. Is the API unusable for it now?**

It's still usable. A Bundle filled in claude.ai can hold more than 1,000 entries in a list, and the Claude Tag API (beta, Claude Enterprise only) lets you read that list, send it back, and remove entries from it.

The cap matters when you add. To add an entry, bring the list down to 1,000 in the same Update Bundle Repositories request. With 1,200 distinct entries, adding one means leaving out at least 201 existing ones. Otherwise the request returns `400` with `repository_limit_exceeded`.